Rogo, the finance AI platform, is about enabling workflows that didn't exist before and not just speeding things up, according to its Head of Product, Strib Walker. He said users can create and iterate on full outputs such as decks and financial models much earlier in the process, and can explore multiple directions in parallel. Walker added that users often go from skepticism to excitement once they see something usable emerge, and that the shift tends to stick once they validate the results.